**`sandbox.bwrapPath` and `sandbox.enableWeakerNestedSandbox`**

These keys adjust the Claude Code sandbox that isolates Bash commands from the filesystem and network. `sandbox.bwrapPath` points the sandbox at a bubblewrap binary located outside `PATH`, and it can be set only in managed settings, the ones an organization deploys. `sandbox.enableWeakerNestedSandbox` runs the Linux sandbox inside an unprivileged container, and it can go in any settings file: user, project, local or managed.